A condition mentioned only as history, a diagnosis that is still uncertain, or a symptom already accounted for by a coded diagnosis is left off an encounter's claim. What goes on are the reason for visit and the conditions the visit actually managed. Sorting a clinical note's conditions into those two groups is called claim selection, and it is the first of three listed steps in the Claude for Healthcare plugin's ICD-10-CM Coding Skill.